**Q: What did the Claude Code VS Code extension's new look gain in 2.1.334?**

The new look, an alternative interface in the VS Code extension, received these additions among others in Claude Code 2.1.334:

- Queued messages got Remove, Edit and Send now.
- A Try again button appears under replies that failed on a server error, overload or lost connection.
- Text selected in a reply offers Quote and Side question.
- Replies can show Mermaid diagrams, with Show source to read their text.
- Session history shows a "Needs input" label for a session you switched away from that is waiting for you.
- The command menu includes "Turn off new look…".